A coding assistant receives two requests from Claude in one turn: write a file, then run the tests. The write fails, so the application sensibly skips the tests. Its developer now plans to report only the failed write and say nothing about the skipped step.

Under parallel tool use in the Claude API, each `tool_use` block needs a matching `tool_result`, including calls the application chose not to run. For a skipped call, the result carries `is_error: true` and a brief explanation:

```json
{
  "type": "tool_result",
  "tool_use_id": "toolu_02",
  "is_error": true,
  "content": "Not executed: the preceding write_file call failed."
}
```

Here `tool_use_id` identifies the test call that never ran, and `content` tells Claude why. This block goes in the same user message as the result for the failed `write_file` call, so both requests from the turn are answered together.